During code review at a car-rental startup, a teammate leaves a comment on a Rust pull request that uploads rental agreements for Claude to read: "Aren't we missing a special opt-in header here?" The author hesitates and starts drafting code to add one.

That code is unnecessary. The Files API, which lets an application upload a file and refer to it by ID in messages, needs no beta header in the Anthropic Rust SDK. Every file operation starts from `client.files()`: `upload`, `download`, `list`, `retrieve_metadata` and `delete`. The upload in the pull request is already complete as written:

```rust
use anthropic::Upload;

let upload = Upload::from_path("agreement.pdf").await?.content_type("application/pdf");
let file = client.files().upload(upload).await?;
```

The author can answer the comment and merge with no header added.